An infrastructure engineer is keeping several business-critical automated workers running on servers his own team maintains, and he wonders whether other companies regard that arrangement as settled. Canto, a digital asset management company with about 260 employees, did not. In Anthropic's "Voice of the CEO" customer interview, Canto CEO Wain Kellum was asked what the company was still figuring out about its agents on Claude. Alongside governance, guardrails, and security, he named hosting: "We're also looking for better ways to host and operate mission-critical agents than running them on our own cloud infrastructure and managing them ourselves." At the time of the interview, then, self-hosting and self-management were what Canto was trying to improve on. Kellum did not name a replacement; he described an ongoing search for a better way to host and operate those agents.